While tidying a shared HTTP wrapper, Mei, a developer at an agriculture analytics firm, wants to strip headers that the default-settings call for Claude Code does not need. Two of them start with `anthropic-`, and she is unsure which can go.

On `POST /v1/organizations/claude_code/managed_settings/rbac_group_default`, the Claude API endpoint that sets the default Claude Code managed settings, the two headers differ. `anthropic-version` is an optional string, and a sample value is `2026-10-21`. `anthropic-beta` has to stay: every request must include `ce-claude-code-managed-settings-2026-10-06`, and a request without it returns `404`.

```bash
-H 'anthropic-version: 2026-10-21' \
-H 'anthropic-beta: ce-claude-code-managed-settings-2026-10-06'
```

Mei may omit the first line but never the second. The beta header reflects the status of the Claude Code Managed Settings API, which is in beta for Claude Enterprise organizations only and accepts an organization-level Admin API key with the `write:claude_code_managed_settings` scope.